Which tools usually sit beside computer use in a Claude API request? For a model like `claude-opus-5-6`, the typical companions are a text editor and bash, and all three share one `tools` list in the Messages API call. Declare the editor as `{"type": "text_editor_20250728", "name": "str_replace_based_edit_tool"}` and bash as `{"type": "bash_20250124", "name": "bash"}`. Desktop control itself comes from the computer use toolset entry, `{"type": "computer_toolset_20260801"}`, which may also be declared with no other tools.